**The hidden cost of a guessed time punch**

A guessed clock-out time is dangerous because the resulting paycheck gives no sign of being wrong, and so it goes unreviewed. When the guess falls short, the employee has worked unpaid. When it runs over, the business owner has paid too much and never finds out. For these reasons, estimating a missing punch is ranked as the most damaging action possible by the payroll-prep skill in Anthropic's Small Business plugin, which instructs Claude never to do it.